A conference-schedule builder on the Claude API has a coordinating agent that passes room checks and speaker-bio drafts to helper agents. Its developer tuned the coordinator for speed, counted only the coordinator's spending, and left the helpers alone.

Those helpers are subagents, and a measured latency search covers them in two ways. Their model and effort form a separate axis, searched in the same way as the main model's, so the developer lays out candidate settings for them too.

The cost limit per task, the most the user accepts paying for one task, applies to the whole configuration. For the schedule builder, what the subagents spend is counted together with what the coordinator spends before a setup is judged against that limit.